**How to submit a Claude plugin to your organization's library**

These steps apply to Claude Team and Enterprise plans, for a plugin you uploaded or created in Customize.

1. Go to Customize > Plugins.
2. Open the plugin.
3. Click "Publish to org."
4. If your organization requires review, pick how you'd like the plugin offered: Available to install, Installed by default, or Required. Release notes for the reviewer are optional. Then submit.

**What the reviewer decides.** In an organization that requires review, an owner, or someone with permission to review requests, checks the plugin before it is published. The option you picked in step 4 is a proposal: it appears preselected for the reviewer, who is free to change it. The audience is the reviewer's choice as well, either everyone or specific groups.

**While you wait.** Your own copy remains yours to use and edit, and you can withdraw the submission. The plugin displays one of three statuses: pending, changes requested (together with the reviewer's note), or published. An email arrives when it is approved.

**If step 3 isn't there.** A missing "Publish to org" has two possible causes. Your organization may have publishing turned off, or the plugin may not be one you created. Plugins that a colleague shared with you can't be published, and neither can plugins installed from a marketplace or from your organization's library. When the plugin is your own and the option is still absent, check with your organization owner.